Fatima, a QA engineer on a Model Context Protocol (MCP) SDK, checks protocol behavior by reading message logs by eye and asks whether a common method exists.

SEP-1730, the MCP SDK tiering proposal created on 2025-10-29, requires all SDKs to undergo conformance testing by protocol trace validation. A test suite executes a scenario against the SDK and collects the protocol messages it produces. The suite submits that trace to a validator, receives a compliance report and returns a pass/fail result.

For the initial version of tiering, the proposal chose a simplified form: each SDK has an example server, and simplified conformance tests run against it. Fatima's first task under that design is to provide such a server. The details were left to a separate Conformance Testing RFC. SEP-1730 is Final and historical, so the current MCP specification and changelog are authoritative.